A rep who wants something quick to scan ahead of a sales call can ask Claude to prepare them for the deal. Provided the CRM (for instance HubSpot or Salesforce) is connected, Claude looks through it for opportunities resembling the current one and compares the deals that were won against those that were lost. The most important findings and figures from that comparison are collected into a deal preparation artifact, so the rep enters the conversation prepared.